**Q: Order of auth checks before hitting the Zoom API?**

The Authorization Patterns reference in the partner-built Zoom plugin for Claude lays out an authorization validation flow with four steps, in this order:

1. Check token validity.
2. Validate required scopes.
3. Check resource permissions.
4. Execute the operation.

The flow starts with whether the token is expired or revoked. Next comes whether the token holds the scopes, meaning the named OAuth permissions, that the operation needs. The third step asks whether the user has access to the particular resource. The Zoom API is called only in the fourth step. This flow is a pattern for your own backend, and it does not describe Zoom's internal authorization mechanisms.